**`certificates.caSecret` and the final Helm cleanup for an MCP tunnel**

`certificates.caSecret` is the Helm value that names the Kubernetes Secret holding a certificate authority (CA) and key that you supplied to a Claude Enterprise MCP tunnel. It also tells you what to spare in the last step of replacing that CA. The Secret it names stays, and so does the `mcp-tunnel` Secret. Cluster by cluster, you delete the old CA's Secret, using the name you recorded before changing the value, along with any new Secret left unused because a step was repeated.